**Claude for Financial Advisors: the problem it addresses and how the work is divided**

Claude for Financial Advisors is an Anthropic offering for advisory firms. It connects Claude to the tools a firm already runs on and comes with ready-made workflows for four kinds of task: meeting prep, follow-ups, CRM updates and compliance checks. A CRM is the customer relationship management system in which a firm keeps its client records.

Anthropic's case for the product rests on a claim about time. On its page for the webinar "Inside Claude for Financial Advisors," the company says that most advisors spend more of their week getting ready for client meetings and following up on them than sitting with clients. By Anthropic's account, one client review can mean pulling from five places: the CRM, the custodian (the institution that holds client assets), portfolio reporting, the financial plan and the notes from the last meeting. Every follow-up is then logged by hand.

The workflows cover both sides of the meeting. Beforehand, Claude preps the client review by pulling from the firm's CRM, custodian, portfolio reporting and meeting notes. For follow-ups, CRM updates and compliance checks, Claude writes drafts, which the advisor reviews and approves.

Anthropic sums up the division of labor in two sentences addressed to advisors: "Claude does the heavy lifting. You give the advice." In that description, gathering material and drafting fall to Claude, and advising the client remains the job of the human advisor.